A school district's desktop administrator is piloting Claude with teachers and wants to begin with hands-on sessions only. For now, nothing should start by itself at a set time, neither saved morning prompts nor follow-ups that Claude arranges for later.

One configuration key in Claude Desktop on third-party (3P) covers both: `scheduledTasksEnabled`. It turns scheduled tasks, prompts saved with a schedule, on or off in the Claude tab and the Code tab. Setting it to `false` also turns off reminders, which Claude Desktop 20.12914.0 or later sends into a task at a set time so that Claude goes on working there.

With the key at `false`, Claude can't set reminders, and reminders that are already waiting aren't sent. A teacher who asked for a check-in before the change won't receive it, so the administrator should tell staff beforehand.